# Constant Interval or Exponential Backoff: Two Retry Strategies in a Zoom Bot

The Meeting SDK Bot (Linux) guide in the partner-built Zoom plugin for Claude (anthropics/knowledge-work-plugins) handles two different failures in two different ways. Both are configured in a C++ struct named `BotConfig`.

| | Join retry | Mid-meeting reconnection |
|---|---|---|
| Cause | Owner not yet present | Network failure |
| Default attempts | `join_retry_attempts = 5` | `reconnect_max_attempts = 3` |
| Default delay | `join_retry_interval_ms = 60000` | `reconnect_base_delay_ms = 2000` |
| Pattern | Constant, 60 seconds | Exponential: 2s, 4s, 8s |

**Join retry** exists because of how OBF tokens work. An OBF token lets the bot join "on behalf of" a Zoom user, and such a join needs the owner to be in the meeting. The bot keeps trying at a configurable interval until the owner joins, while a circuit breaker, a fixed ceiling on attempts, stops it from trying forever. By default it makes up to five attempts spaced one minute apart.

**Reconnection** applies once the bot is already in the meeting and loses its connection. Here the wait starts at two seconds and doubles, and the default allows three attempts.

Three further defaults in `BotConfig` are separate from both strategies. SDK authentication times out after 10 seconds (`auth_timeout_ms = 10000`). Each single join attempt times out after 30 seconds (`join_timeout_ms = 30000`), a limit distinct from the 60-second interval between join retries. When a webhook is unavailable, the bot polls the meeting schedule every 30 seconds (`schedule_poll_interval_ms = 30000`).